The `Message` produced by `MessageAccumulator` in the Anthropic Java SDK is where the stop reason, usage and tool calls of a streamed Claude response can be read, alongside its content. Feed the accumulator every event, then retrieve the result after the stream has been consumed completely; earlier retrieval throws. Joining the deltas (the incremental pieces of the reply) by hand is the approach to avoid.

```java
MessageAccumulator accumulator = MessageAccumulator.create();
try (StreamResponse<RawMessageStreamEvent> streamResponse = client.messages().createStreaming(params)) {
    streamResponse.stream().forEach(accumulator::accumulate);
}
Message message = accumulator.message();
```

`params` is the request's `MessageCreateParams`.